**Why Claude might not produce an Excel or PDF file in a finance chat**

Suppose you ask Claude for an Excel workbook, a PDF, a Word document or a PowerPoint deck and it can't make one, or it can't run code or publish an artifact. One cause is that Claude has already used your linked accounts earlier in that chat through Personal Finance in Claude, after which those actions may be unavailable. In that situation you can ask for a plain text file like .csv, .md or .html, or for a table shown in the chat.